**Why longer or reworded answers still scored as correct**

An answer that added a code example, listed specific dates or broke a process into more steps than the reference could still pass in the Claude Cookbook's retrieval augmented generation (RAG) evaluation, published July 2, 2024. One answer about choosing a model for lower latency went further than the reference by describing Opus, Sonnet and Haiku, and it was accepted. The test was substance rather than matching words, so additions were fine provided they conflicted with nothing in the reference and every critical point was present. The model applying that standard in the recorded run was Claude 3.5 Sonnet.